To produce a cost-basis sheet, `quote-build` needs the real number, and so does `daily-production-report` when it prices downtime; neither should ask a person for it on every run. That need separates these figures from credentials, which are used opaquely and are never put on display. The Claude for Manufacturing plugin consequently keeps the actual values in storage, sensitive as they are, for the labor rate, burden rate, margin rules and the downtime cost per hour derived from them.